The Claude Academy AI-native SDLC playbook is a guide to the software development lifecycle (SDLC). Its closing conclusion is that models and harnesses have become more advanced, and that this progress lets organizations transform the whole lifecycle. Changing how code gets produced is one part of that shift, but the playbook's claim reaches further, to the entire process of developing software.